**A conversation before writing a first Claude agent**

Two developers were planning a calendar agent on the Claude API with the Anthropic Python SDK.

"I heard there's something called the tool runner," Priya said. "What is it for?"

"It's an SDK abstraction that can replace an agentic loop you'd otherwise write yourself, meaning the code that keeps running tools and returning results," Marco answered. "Anthropic's tutorial 'Build a tool-using agent' gets there in five rings. You write the loop by hand and then swap the runner in. Any ring runs on its own if you paste it into a fresh file."

"What does a single call involve?"

"Four steps. You send the user's message with a `tools` array. Claude returns a `tool_use` content block. Your code runs the tool. Then you make a second request that contains a `tool_result` block with the output."

Priya asked how Claude knows which call a result belongs to.

"Each `tool_use` block has a unique `id` next to the tool `name` and the `input`. The result must repeat that value in `tool_use_id`." He typed an example, where `tool_use` was the block from Claude's response and `result` was the tool's output:

```python
{"type": "tool_result", "tool_use_id": tool_use.id, "content": json.dumps(result)}
```

"So the second request holds only that block?"

"No, it also holds the history. Start with the original user message, then add Claude's own response, then the message with the result." He added the middle entry:

```python
{"role": "assistant", "content": response.content}
```

"That line is there so Claude sees the whole exchange when it writes the reply."